**Provisioning development servers ahead of time**

Marek builds his company's development servers from a standard image and likes every tool to be in place before anyone logs in. Developers will soon point Claude at those servers, and he wants the Claude components under his own update routine.

SSH remote sessions in Claude Desktop on third-party (3P), version 1.40609.0 or later, allow for this. A session uses two components on the host: the Claude Code engine, which edits files and runs commands, and a remote server, which starts the engine. In the deploy step of a session, Claude Desktop places both under `~/.claude/remote/` in the SSH user's home directory. Administrators can also preinstall the remote server and Claude Code on SSH hosts and keep them up to date.

Marek still needs each server allowed in `sshHostAllowlist`, and each needs its own network route to the inference endpoint.